A stand-up, also called a daily sync, has three purposes according to the stakeholder-update skill in Anthropic's product-management plugin: to surface blockers, to coordinate work and to maintain momentum. Its format has each person share three things in turn. They say what they accomplished since the last sync, what they are working on next, and what is blocking them.